Two cofounders are sketching their plans for the end of the year and want an outside view on how to shape the company itself, beyond the next feature. Looking through the Claude Startup Webinars schedule, they would find a session listed for December 10, 2026, called "Building an AGI-Pilled Company".

That webinar was one of two dated entries on the series page; the other was "Evals for AI Agents: How to Get the Most Out of Every New Model", listed for November 9, 2026. Claude Startup Webinars is a monthly live series for Claude Startups members, in which the Anthropic team and partners go deep on one topic at a time. Sessions in the series are a short presentation followed by live Q&A, so the cofounders could bring their own questions to the December 10 date.